**`redacted_thinking` blocks got dropped in my Claude API replay. How do I identify them across requests?**

Key a `redacted_thinking` block by its `data`, and a regular `thinking` block by its `signature`. When the preserved-thinking check (Claude Fable 5.2, Opus 5.5+ and other models that have it) drops a block in `drop_block` mode, the `input_transformations` entry carries a `path`. Resolve that path against the request body you sent to get the block, then take the key from the block itself. In Python, with `block` already resolved:

```python
def drop_key(block):
    if block["type"] == "redacted_thinking":
        return block["data"]
    return block["signature"]
```

The key stays stable across requests, so one block is counted once per conversation however often it fails.